**Two ways of using AI at work: chatbot use and embedded use**

Anthropic's guide to deploying Claude Cowork, titled "Deploying Claude across your organization," draws a contrast for leaders of teams that don't write code. These are teams whose output is financial models, contracts, regulatory filings, decks, executive reports and pipeline reviews.

**Chatbot use.** The guide tells its reader that AI has been on every board agenda for two years. Engineers at the reader's company are power users, it says, but most of the organization still treats AI as a chatbot. The pattern has three steps: "ask a question, get an answer, go do the work yourself."

**Embedded use.** Anthropic's claim is that the employees seeing real results are the ones who embed AI into how work actually gets done. The guide gives three illustrations of such AI:

- It reads the same spreadsheets that the analysts read.
- It drafts against the same templates that the legal team uses.
- It updates the same CRM that the sales reps live in.

**Where the two differ.** In the first pattern the person receives an answer and still has the task ahead of them. In the second, the AI works with the team's own materials and hands back finished work rather than suggestions.

**The product behind the second pattern.** Claude Cowork connects to a user's desktop and files for end-to-end task completion. Anthropic sums up this way of working as "Delegate to Claude."